Customers of a houseplant-care hotline sometimes report an odd reply, and its developer has been copying each exchange into a spreadsheet by hand to look it up later. Claude Models on Google Cloud (Google managed) has a proper route: Agent Platform's request-response logging service records prompts and completions. Enabling it doesn't give Google or Anthropic any access to your content.

Keep it distinct from data sharing, a separate setting that does give Anthropic access to prompts and responses for Claude Opus 5.6. The hotline runs on that model with data sharing on, so the logging change needs care. In the `setPublisherModelConfig` request that changes logging, set `updateMask` to `loggingConfig` so data sharing stays on. Unless the project is approved for zero data retention, Claude Opus 5.6 requests return a 403 error while data sharing is off.